The runner's client-side compaction option, once part of the Claude SDK tool runner (beta), is gone from Python SDK 1.0.0 and from the TypeScript and Ruby releases that send API version `2026-10-21`. Code that depends on it has to migrate. One replacement is server-side compaction: the beta `compact-2026-01-12` with a `compact_20260112` edit in `context_management`. The other is on-demand compaction with `compact_before_next_turn()` (`anthropic` 1.7.0 and later) or `compactBeforeNextTurn()` (`@anthropic-ai/sdk` 0.127.0 and later), under the beta `compact-2026-09-04` on supported models and platforms.